A subagent in Claude Code is an isolated Claude instance with its own context window. It takes a task, does the work, and returns only the final result to the parent, the instance that delegated the task. Anthropic's article "How Claude Code works in large codebases" (May 14, 2026) describes one use: once the harness of extensions built around the model is in place, some teams spin up a read-only subagent to map a subsystem and write its findings to a file. The main agent then makes its edits with the full picture.